A client at a family clinic said her hearing is "sometime around the twelfth." The student holding the finished write-up is eager to start his analysis and asks what he should confirm first.

Each summary from the `/legal-clinic:client-intake` skill in Anthropic's claude-for-legal legal-clinic plugin includes a checklist titled Verification prompts for the student, to be completed before analysis. It asks him to do three things. First, he confirms the specific facts the intake relies on, either with the client or from documents. Second, he confirms any deadline date "from the actual notice/court document, not client's memory." Third, he treats any legal conclusion in the summary as a starting hypothesis and researches it before relying on it.

For this client, that means getting the court paper that states the hearing date before trusting "around the twelfth."